**What BLE security settings should my firmware use for a Hardware Buddy device?**

Require LE Secure Connections bonding, as the Hardware Buddy protocol reference in anthropics/claude-desktop-buddy recommends for devices that talk to the Claude desktop apps. It names these settings:

- Mark your Nordic UART Service (NUS) characteristics as encrypted-only. NUS is the serial-over-BLE service that the protocol runs on.
- Mark the CCCD of the TX characteristic, the one that notifies from device to desktop, as encrypted-only too.
- Advertise DisplayOnly IO capability.

This is a recommendation that the desktop app doesn't enforce, since it also connects to unencrypted devices. The reason to follow it is that transcript snippets and tool-call hints cross the link.